**How long a plugin's local MCP process lives**

One whole Claude Code session is the lifespan of a locally spawned Model Context Protocol (MCP) server: the process stays up throughout the session and ends when Claude Code exits. Claude Code starts it from the `command` and `args` in the plugin's configuration, and the two sides trade JSON-RPC messages through standard input and standard output. The plugin-dev plugin's mcp-integration reference describes this as the process lifecycle of the stdio server type.